A recurring monthly charge disappeared from the books at the architecture firm where Camille handles finance. The firm had moved from the Claude Team plan to the Enterprise plan, and she asks IT whether somebody switched something off.

IT can check the Compliance API. GET `/v1/compliance/activities` returns a `claude_enterprise_upgrade_credit_updated` activity when an organization admin cancels, or turns back on, the monthly usage credit that the organization receives for upgrading from the Team plan to the Enterprise plan, together with the recurring monthly charge that accompanies it. Filtering `activity_types[]` to that type isolates these events. The `action` field is `cancelled`, `resumed` or `unspecified`, and the activity also carries an `actor` and an optional `created_at`. A `cancelled` entry would tell Camille that the credit was cancelled along with its monthly charge, and `resumed` would mean that both were turned back on.